**My agent piles up old function results and thinking over dozens of requests. What does the API offer for keeping that under control?**

Look at the `context_management` parameter of the beta Messages API (`POST /v1/messages`). It controls how Claude manages context across multiple requests, such as whether to clear function results. Its `edits` array accepts three kinds of edit:

- `clear_tool_uses_20250919` clears tool uses.
- `clear_thinking_20251015` removes thinking blocks from older assistant turns.
- `compact_20260112` automatically compacts older context when a trigger threshold is reached.

```json
{
  "context_management": {
    "edits": [{"type": "clear_tool_uses_20250919"}]
  }
}
```

Keep in mind that `context_management` cannot be combined with the separate top-level `compaction` parameter in the same request.